Tidying a repository for a hotel concierge bot, a developer renames `agents/bot.md` to `agents/concierge.md`. After applying, the workspace holds two agents where she expected one.

The explanation lies in how `ant apply`, the CLI command (version 1.30.0 or later) that syncs Claude API resources with files, treats a missing file. When a file is deleted, its resource stays and the command prints a warning. A rename therefore declares a brand-new resource under the new name, while the old one remains until it is pruned.

To remove the leftover, she runs:

```bash
ant apply --prune
```

Removal depends on the kind. `--prune` archives the resource, except for a skill, which it deletes. Here the agent created from `bot.md` is archived, and the one created from `concierge.md` carries on.